A developer behind a school-timetabling tool tests a backup of self-hosted Claude Managed Agents on Docker Compose. He runs this in the Compose directory with the stack up, using his own backup and key paths:

```bash
docker compose exec -T postgres sh -c 'psql -U "$POSTGRES_USER" -d postgres \
    -c "DROP DATABASE IF EXISTS ${POSTGRES_DB}_restored" -c "CREATE DATABASE ${POSTGRES_DB}_restored"' \
  && age -d -i cma-backup.agekey cma_server-<old-version>.dump.age \
  | docker compose exec -T postgres sh -c 'pg_restore -U "$POSTGRES_USER" -d "${POSTGRES_DB}_restored" --no-owner --exit-on-error'
```

The output shows `DROP DATABASE` and `CREATE DATABASE`, with no error following, and he isn't sure that anything worked.

That output is what success looks like. Had an error appeared, he would fix its cause and run the identical command again, which begins by dropping any existing `_restored` database.

To finish, he deletes the second database:

```bash
docker compose exec -T postgres sh -c 'psql -U "$POSTGRES_USER" -d postgres -c "DROP DATABASE ${POSTGRES_DB}_restored"'
```